**Q: A comment in our repo says "Haiku won't cache anything under 4,096 tokens." Still accurate now that we're on Claude Haiku 5.5?**

That comment describes Claude Haiku 4.5 and should be updated. On Claude Haiku 5.5 the minimum cacheable prompt length is 512 tokens, down from 4,096.

A prompt whose length falls between those two numbers is cached on Claude Haiku 5.5, provided the request sets `cache_control`. Take a 900-token routing prompt that already carries `cache_control`. It was below the minimum on Claude Haiku 4.5, and it qualifies on Claude Haiku 5.5 with no code change. A prompt shorter than 512 tokens is still under the minimum.